**Q: Writing the Kubernetes part of our runbook for self-hosted Claude Managed Agents. What namespace and secret name hold the key that signs agent tokens?**

The namespace is `cma-server`, and the secret is called `cma-agent-identity`. It holds the agent identity signing key, which the server uses to sign the short-lived JWTs that name each agent. Create it from the key file:

```bash
kubectl -n cma-server create secret generic cma-agent-identity --from-file=agent-identity/signing-key.pem
```

Creating the secret is only half of handing over the key. In the server chart's values file, also set `server.agentIdentity.secretName` to `cma-agent-identity`. Put both actions in the runbook as a pair, with the `kubectl` command first.